**I assumed commerce-agents rebuilds the system prompt on each turn to work in the per-request data. Is that how it's done?**

It isn't. A design rule in the CLAUDE.md of anthropics/commerce-agents requires the static prompt and the `tools[]` list to be the same bytes on every turn. Data specific to a request goes elsewhere, in a fenced system message placed after the user's message. Conversation history is append-only, meaning that new messages are added at the end and earlier ones are left as they are. One condition applies to this design: a model before 5.5 gets a different loop, which the repository describes in `docs/deployment.md` under the heading "Earlier models".